**Claude Enterprise Analytics API: session counting**

The Claude Enterprise Analytics API now applies a per-day rule to chats in Chat and Cowork unified. Such a chat counts as a session on each UTC day that Claude successfully runs a Bash command in it, or creates or edits a file in it. Anthropic's Claude changelog says this counting change is rolling out gradually.